# Decision guide: a setting or a policy mod for Claude Code?

Mods are plugins that run unsandboxed code inside Claude Code. An administrator who deploys managed settings has several ways to control them, and the goal decides the tool.

**Goal: no user's mod runs at all.** Write no code. Set the built-in guard's `allowManagedModsOnly` option:

```json
{
  "pluginConfigs": {
    "cc-plugin-sec-default@builtin": {
      "options": { "allowManagedModsOnly": true }
    }
  }
}
```

A policy mod of your own is worth writing only when you want to allow some users' mods and refuse others, or to record what mods do.

**Goal: admit some mods and turn others away.** Write a policy mod that hooks `plugin.register`. Claude Code sends that event each time another mod is about to load, carrying the list that `claude plugin validate` prints. A mod listed in the `prependPlugins` setting can read the list and refuse the loading mod.

**Goal: let a mod load but stop one thing it does.** Most mods API calls can be handled by name. A hook on the `fs.write` event, for example, receives other mods' `$.fs.write` calls. Check who made the call, then return `{ deny: 'your reason' }` to block that call while the mod stays loaded.

**Goal: keep a record.** The same by-name hooks can log calls and pass them on. If the record has to go somewhere other than the debug log, call `$.http.fetch` from the `tool.call` and `fs.write` hooks.

**Goal: observe what survives users' mods.** List your mod in `appendPlugins`. It then runs after every user's mod and sees only the events they pass along, in the form they pass them. That position doesn't show the original request, so an audit of what was asked for belongs in `prependPlugins`.